**I wrote "you may run any npm command" in my `CLAUDE.md`, but Claude Code still asks for approval. Shouldn't that count as permission?**

It doesn't, because permission rules are enforced by Claude Code and not by the model. What you write in a prompt or in `CLAUDE.md` shapes what Claude tries to do, but it leaves the rules unchanged. The same holds in reverse: telling Claude never to run a command is guidance and doesn't create a deny rule. To actually grant or revoke access, use one of these: the `/permissions` dialog, allow, ask, or deny permission rules, a permission mode, or a PreToolUse hook.